**What should go where on a product dashboard, top to bottom, according to Anthropic's metrics-review skill?**

The metrics-review skill, part of the product-management plugin in Anthropic's GitHub repository anthropics/knowledge-work-plugins, recommends five tiers. The top row holds the North Star metric, the one at the top of the metrics hierarchy, with its trend line and target. The second row is a scorecard of L1 metrics, the health indicators such as acquisition, activation, engagement, retention, revenue and satisfaction. Key funnels or conversion metrics take the third row, and recent experiments and launches take the fourth. At the bottom, or behind a drill-down, sit the L2 (diagnostic) metrics, segment breakdowns and detailed time series used for investigation.